A cooking school saves its live classes so students can rewatch them. The programmer behind its Windows app wants a red dot on screen while a class is being saved, and a prompt when the chef asks a student to turn on the microphone.

Both events sit in the recording group of `IZoomVideoSDKDelegate`, the C++ event interface of the Zoom Video SDK for Windows. The Windows API reference in the Zoom plugin of Anthropic's knowledge-work-plugins repository lists three callbacks there. `onCloudRecordingStatus` passes a `RecordingStatus` and an `IZoomVideoSDKRecordingConsentHandler*`; the status can drive the red dot. `onUserRecordingConsent` passes one user. `onHostAskUnmute` takes no arguments and is listed among the recording callbacks rather than the audio ones, so it is easy to overlook when building the prompt.

```cpp
virtual void onCloudRecordingStatus(RecordingStatus status,
                                   IZoomVideoSDKRecordingConsentHandler* pHandler) = 0;
virtual void onUserRecordingConsent(IZoomVideoSDKUser* pUser) = 0;
virtual void onHostAskUnmute() = 0;
```